A team that has no IP portfolio register yet, or that passes `--rebuild`, goes through a three-step setup in the IP Counsel plugin (`ip-legal`): identify where the portfolio data comes from, calculate each asset's deadlines, then generate `portfolio.yaml`. The opening move is to read the plugin's configuration file at `~/.claude/plugins/config/claude-for-legal/ip-legal/CLAUDE.md`. Anthropic's `/ip-legal:portfolio` skill, published in the claude-for-legal GitHub repository, calls this procedure Mode 1: Initialise.